A small agency maintains a PHP storefront for a tea merchant and a Ruby booking tool for a pottery studio. Both clients ask why Claude-written text is sometimes slow to appear, and the agency has no per-request record to consult.

OpenTelemetry tracing in the Anthropic SDK gives it one, as the SDK emits a span for each request it sends. The first step is getting the latest SDK, and each language has its own detail.

In PHP, the SDK is installed together with Guzzle 7:

```bash
composer require "anthropic-ai/sdk" "guzzlehttp/guzzle:^7"
```

In Ruby, the `Gemfile` decides the command:

```bash
# Gemfile already lists anthropic
bundle update anthropic

# Gemfile doesn't list anthropic yet
bundle add anthropic
```

Whichever project doesn't use the OpenTelemetry SDK yet also installs it, with a console exporter for printing spans.